**Q: What exactly goes in the model field for Haiku 4.5 on the Claude API? I want the fixed version, not some shorthand.**

Use `claude-haiku-4-5-20251001`. That string is the Claude API model ID for Claude Haiku 4.5, and it names a pinned snapshot of the model. The shorter `claude-haiku-4-5` is also accepted on the Claude API, but it is a convenience alias: it resolves to the snapshot `claude-haiku-4-5-20251001`, so both strings reach the same model. If your goal is to have the exact snapshot spelled out in your code, write the dated ID. Other platforms, such as Amazon Bedrock, use their own ID formats for Claude Haiku 4.5.